Site safety check requests from Claude in Chrome and from the built-in browser are logged by Anthropic in an Enterprise Admin Console deployment of Claude Desktop. The logs contain the user's account ID, IP address, the timestamp of the request, and the user's OS/Chrome version. When a checked site is on Anthropic's site safety list, Anthropic also keeps a separate record that includes the site's host name, with no account ID, organization ID, or IP address.